**What can I do with Claude Tag Bundle credentials through the API?**

The beta organization API gives you five operations on the credentials that a Claude Tag Bundle holds: list, create, get, update and delete. All of them live under `/v1/organizations/claude_tag/bundles/{bundle_id}/credentials`, where `bundle_id` identifies the Bundle. Listing and creating use that path directly. Getting, updating and deleting act on one credential, so they add its `credential_id` to the end:

```
GET    .../{bundle_id}/credentials
POST   .../{bundle_id}/credentials
GET    .../{bundle_id}/credentials/{credential_id}
POST   .../{bundle_id}/credentials/{credential_id}
DELETE .../{bundle_id}/credentials/{credential_id}
```

In order, those lines are list, create, get, update and delete, with `...` standing for `/v1/organizations/claude_tag/bundles`.